A data team at a publishing house works on Google Cloud. Their engineer, Farah, has a project name, a workspace ID and the ID of a credential store for their agents, but she is not sure where the first two values belong in the lookup request.

On Google Cloud (Anthropic managed), the beta Retrieve a Vault request carries both in the URL path. A vault stores credentials for Claude Managed Agents to use during sessions. The host is `claude.googleapis.com`, the location segment is `global`, and the usual `/v1/vaults/$VAULT_ID` route follows `/invoke`:

```bash
curl https://claude.googleapis.com/v1/projects/$ANTHROPIC_GOOGLE_CLOUD_PROJECT/locations/global/workspaces/$ANTHROPIC_GOOGLE_CLOUD_WORKSPACE_ID/invoke/v1/vaults/$VAULT_ID \
    -H 'anthropic-version: 2026-10-21' \
    -H 'anthropic-beta: managed-agents-2026-04-01' \
    -H "Authorization: Bearer $(gcloud auth application-default print-access-token)"
```

Farah puts the project after `/projects/` and the workspace ID after `/workspaces/`. This example sends no workspace header.